# Briefing: Breakout Room Error Codes in the Zoom Windows Meeting SDK

The breakout rooms example in the Zoom plugin for Claude, based on Zoom Windows Meeting SDK v6.7.2.26830, lists eight breakout room (BO) error codes. They are numbered 0 through 6, plus 100. The example's listener for the Admin role, the role that manages running rooms, receives a `BOControllerError` value in this callback:

```cpp
void onStartBOError(BOControllerError errCode) override {
    std::cerr << "[BO] Start error: " << errCode << std::endl;
}
```

**Codes 0 to 3**

- Code 0, `BOControllerError_NULL_POINTER`, means that the BO controller is null and the SDK is not initialized. Zero is an error value in this list.
- Code 1, `BOControllerError_WRONG_CURRENT_STATUS`, signals an incorrect current status.
- Code 2, `BOControllerError_TOKEN_NOT_READY`, signals that the token is not ready.
- Code 3, `BOControllerError_NO_PRIVILEGE`, means that there is no privilege to perform the action.

**Codes 4 and 5, both about uploading the room list**

- Code 4, `BOControllerError_BO_LIST_IS_UPLOADING`, reports that the BO list is being uploaded.
- Code 5, `BOControllerError_UPLOAD_FAIL`, reports that the upload of the BO list failed.

**Code 6**

- `BOControllerError_NO_ONE_HAS_BEEN_ASSIGNED` means that breakout rooms cannot start, because no users have been assigned to them.

**Code 100**

- `BOControllerError_UNKNOWN` stands for an unknown error. The list jumps from 6 directly to 100, with nothing in between.